Invoking AgentCore, deploying previews and deploying agent-written CDK infrastructure each have an IAM role ARN stored as a GitHub Actions secret: `AWS_AGENTCORE_ROLE_ARN`, `AWS_PREVIEW_DEPLOY_ROLE_ARN` and `AWS_INFRA_DEPLOY_ROLE_ARN`, in that order. All three values come from the output of the CDK deploy. Together with the IAM user credentials `AWS_ACCESS_KEY_ID` and `AWS_SECRET_ACCESS_KEY`, they make up the five secrets required by the Long-Horizon Coding Agent Demo in the archived anthropics/riv2025-long-horizon-coding-agent-demo repository.